**Q: A colleague told me the Dext connector lets Claude pull live bank balances for every client on our books. True?**

Not for every client. The Dext connector for Claude offers live bank balances for clients connected to Xero, so the feature depends on that connection. Bank balances are one part of the connector's ledger detail features. According to its Claude marketplace listing, those features also cover invoices, aged payables and receivables, fixed assets, journals and wages journals. The listing attaches the Xero condition to the live bank balances, and the tool name reflects it: `get_xero_bank_balances`. All of these ledger features are read-only.